Tomás runs support tooling for a bicycle retailer. His app sends customer emails to Claude with a one-line instruction, "Handle this," and he has been patching the replies by hand because they are not what he had in mind.

What fits his problem is prompt engineering: a set of best practices for writing and improving prompts so that Claude understands exactly what is being asked and how it should respond. His instruction covers neither point.

Tomás rewrites the prompt around those two questions. He states the task, a reply to a customer about an order, and describes the response that he wants, such as a short and friendly message. To learn whether the new version really works better, he needs a separate practice, prompt evaluation, which measures a prompt's effectiveness through automated testing.